While writing a methods paper, a graduate student in sociology wonders how anyone can learn what thousands of people do with a chatbot while still protecting those people's privacy. Anthropic's AI Fluency Index, published in February 2026, offers one example. The study used Anthropic's privacy-preserving analysis tool, which distills user conversations into high-level usage summaries. A long debugging exchange might become "troubleshoot code," and a chat about markets might become "explain economic concepts." Working from such summaries enables bottom-up discovery of AI usage patterns. When the student describes the method, the accurate wording is that the tool reduced Claude.ai conversations to short, general descriptions of use, and that no personally identifiable information appeared in the resulting analysis.